**The total doesn't match the bill**

Marco, a controller at a logistics company, compares his Claude Enterprise invoice with the totals he exported by cost code, and the numbers differ. One busy project shows almost nothing.

The Spend by tag report, under Organization settings > Spend > Usage, isn't a copy of the invoice. Its amounts are shown after the organization's discount and before credits, and they may not match what is billed. Past months can still change, so a figure exported earlier may differ from the same figure today.

The quiet project has a separate cause: usage covered by seats isn't counted. A project used mostly on seats may show little or no spend even when people work in it every day.